Step 2's model×effort frontier, the cost and score results from trying single models at different effort levels, doubles as the benchmark for Step 6 of an eval-driven cost-reduction search on a Claude app. Any multi-model topology, which is a team of models working on one task, is compared against it. The test is put as a question: "does this beat what the effort dial gives for free?" A team that cannot outdo one model with its effort adjusted has not met the bar.